Round eleven of tuning a Claude-powered aquarium troubleshooting bot has just brought spending up to the agreed limit, and the score on the held-out test cases rose in each of the last few rounds. One engineer wants to halt immediately. Another wants to keep going and mention it later.

Neither is right. When cost is a guardrail in eval hill-climbing (iterating on a Claude app against a fixed eval), the budget ceiling is neither a hard wall nor something to ignore. Exceeding it requires asking the person who owns the budget first, so running on quietly is out. Stopping cold is also a mistake while the test score is clearly still climbing.

The limit is a decision point. The engineers report the cumulative spend and the rising test scores to the budget owner, offer to continue, and run another round only if the owner approves.